Inputs may still be processed remotely by a user's AI host, and queries, URLs or report parameters may still be sent to selected providers by optional authorized tools, even when a plugin contains only instructions. These two warnings appear in the Claude marketplace listing for SEO Toolkit & AI Visibility - Automations.app. The listing states that the plugin itself is instruction-only and has no built-in network client and no telemetry.